Strict mode for tools (strict tool use, set with `strict: true`) has stable status on all seven of its supported platforms. They are the Claude API, Amazon Bedrock, Amazon Bedrock (bedrock-runtime), Claude Platform on AWS, Claude Models on Google Cloud (Anthropic managed), Claude Models on Google Cloud (Google managed), and Microsoft Foundry. The feature makes the inputs of a tool call follow the JSON Schema in that tool's definition.